An agent's turn in Claude Managed Agents (beta) is never failed by a consultation with its advisor model that breaks or is cut short. The agent gets a generic failure notice and goes on. To drop just one consultation, address the advisor thread by its `session_thread_id`. Interrupting at the session level ends the advisor thread too, and no advice is delivered. The event used in both cases is `user.interrupt`, and the advisor feature is available everywhere Managed Agents runs except Amazon Bedrock.